**Has the MCP Registry API reached v1 GA?**

*A colleague insists the MCP Registry API v1 already has a release date locked in. I couldn't confirm that. What was the actual status, and how far along was the Server Card work?*

No date was set in the MCP Registry Working Group's charter as last updated on 2026-07-30. Registry API v1 GA (general availability) was listed at the Ideating stage, with both the target date and the champion marked TBD. A finalized, stable v1 specification appeared among the group's success criteria.

Alignment between Server Card and `server.json`, the two formats that describe Model Context Protocol servers, was further along. That item was In Progress with a Q2 2026 target, and @tadasant was its champion.